A warehouse inventory service sends Claude a summary request as soon as it boots, then sets up its monitoring a few lines later. The developer sees later requests in the traces, but the startup request is missing.

The order of setup is the thing to fix. The Anthropic SDK's OpenTelemetry tracing relies on a tracer provider, the object that creates spans (trace records of single operations) and hands them to an exporter. That provider must be registered before the first SDK call that should be traced. In the Python SDK, the registration moves ahead of the startup request:

```python
from anthropic import Anthropic
from opentelemetry import trace
from opentelemetry.sdk.trace import TracerProvider
from opentelemetry.sdk.trace.export import ConsoleSpanExporter, SimpleSpanProcessor

provider = TracerProvider()
provider.add_span_processor(SimpleSpanProcessor(ConsoleSpanExporter()))
trace.set_tracer_provider(provider)

client = Anthropic()
message = client.messages.create(
    model="claude-opus-5-6",
    max_tokens=1024,
    messages=[{"role": "user", "content": "Summarize today's restocking notes"}],
)
```